# Code review: a Claude Code plugin manifest with hard-coded values

A teammate submitted this `.claude-plugin/plugin.json`, along with setup notes telling users to add the team's API URL and token to `settings.json` themselves:

```json
{
  "name": "my-plugin",
  "mcpServers": {
    "team-api": {
      "command": "node",
      "args": ["/Users/dana/my-plugin/server.js"]
    }
  }
}
```

**Comment 1: replace the fixed path.** You can't predict where Claude Code will install the plugin. Write `"args": ["${CLAUDE_PLUGIN_ROOT}/server.js"]`, and in general refer to files and data through `${CLAUDE_PLUGIN_ROOT}`, `${CLAUDE_PLUGIN_DATA}`, or `${CLAUDE_PROJECT_DIR}`. Claude Code substitutes all three in MCP and LSP server configurations, in hook and monitor commands, and in skill, command, and agent content. They are also exported to hook, MCP, and LSP processes, so the running server receives them too.

**Comment 2: drop the manual `settings.json` step.** The `userConfig` manifest key exists so that Claude Code gathers these values in a dialog. Add this key to the manifest:

```json
"userConfig": {
  "api_url": {
    "type": "string",
    "title": "API URL",
    "required": true,
    "description": "Base URL of your team's API"
  },
  "api_token": {
    "type": "string",
    "title": "API token",
    "required": true,
    "description": "Token for your team's API",
    "sensitive": true
  }
}
```

Word `title` and `description` for the user, because the dialog shows the first as the option's label and the second directly under it.

**Comment 3: keep `"sensitive": true` on the token.** For a token or password, that flag masks the input in the dialog and sends the value to Claude Code's credential store rather than to `settings.json`.